Asking what changed in paid media and why is the stated purpose of linking ad accounts to other tools inside Claude through one marketplace plugin. On the advertising side it connects Meta, Google, TikTok, LinkedIn and Microsoft Ads, and it joins them with GA4, Shopify, Klaviyo and Search Console. That plugin is GoMarble, and these connections are the ones its listing names.